A crossword-construction tool wraps each clue check in a helper whose job is to make sure the model reasons before it answers. The helper attaches a fixed allowance of reasoning tokens, and the maintainer wonders what to do with it when leaving Claude Sonnet 4.6 for Claude Sonnet 5.

The helper can be deleted. What it sends is manual extended thinking:

```
thinking: {type: "enabled", budget_tokens: N}
```

Claude Sonnet 4.6 had only deprecated this form. Claude Sonnet 5 (`claude-sonnet-5`), released June 30, 2026, removed it altogether, and a request that still carried it received a 400 error. The same release turned adaptive thinking on by default for Claude Sonnet 5, so a clue check sent to that model had adaptive thinking active without opting in. The maintainer strips out the `budget_tokens` block as part of the switch.